**Tool names for Softr apps and code blocks**

For code blocks on app pages, Claude can call `create_vibe_coding_block`, and the block's data source is handled by `connect_vibe_coding_block_data_source` and `disconnect_vibe_coding_block_data_source`. For the app itself, there are `create_application` and `create_page`, while users, sign-up and the email sender map to `add_application_user`, `configure_application_sign_up` and `configure_application_email_sender`. These tools belong to the Softr connector, which gives Claude access to a Softr workspace.